Dana, a solo developer, wants an AI assistant to set up a database for her side project on Render. Her hesitation is practical: will the string that her app uses to connect to that database end up sitting in the assistant's conversation?

The Claude marketplace listing for the Render connector speaks to this. The connector is Render's official MCP server, which lets AI apps and agents manage Render infrastructure through natural language, including provisioning Render Postgres instances. According to the listing, the server "is designed to keep secrets like connection strings out of your AI app's context." The context is the material that the AI app has in view while it works. This is the listing's statement of design intent, and connection strings are the example of a secret that it names.